A user may want a company's liquidity position analyzed from balance sheet data, a price-to-earnings (P/E) ratio worked out from a stock price of $50 and annual earnings of $2.50 per share, or key financial ratios calculated from attached financial statements. Each of those three tasks appears as an example request under "Example Usage" in the SKILL.md for analyzing-financial-statements, the custom financial ratio skill for Claude in Anthropic's claude-cookbooks GitHub repository.